The 20-token maximum on a Claude Enterprise MCP tunnel applies separately to connect tokens and to setup tokens, allowing 20 of each per tunnel. A token is counted until it's revoked. Expiry has no effect on the count, so a setup token whose 1-day or 7-day lifetime ended months ago still occupies a slot if nobody revoked it, and the same goes for an expired connect token.